Devon leads a support team that moved from one ticket tracker to Asana, and he wants to know what kinds of edits Claude will make when it fits a Cowork plugin to the team.

Anthropic's cowork-plugin-customizer skill, part of the knowledge-work-plugins repository, names four types of changes:

1. Placeholder replacements, used in generic setup, where a template value marked with `~~` gets a real one: `~~Jira` → `Asana`, or `~~your-org-channel` → `#engineering`.
2. Content updates, which modify instructions, skills, workflows or references to match the organization.
3. URL pattern updates, such as `tickets.example.com/your-team/123` → `app.asana.com/0/PROJECT_ID/TASK_ID`.
4. Configuration values, such as workspace IDs, project names and team identifiers.

For Devon's move, the tool name, the ticket links and the workspace ID each fall under one of these types.